# Looking Up One Model in the Claude Models API

The Claude Models API includes an endpoint called Get a Model, which returns the record of a single model. It is an HTTP `GET` request to `/v1/models/{model_id}`.

The only path parameter is `model_id`, a string. It accepts two kinds of value: a model identifier, or a model alias, which is another name that stands for a model. Because both are accepted, the endpoint serves two purposes. A developer who already holds an identifier can use the response to learn about that model. A developer who holds an alias can use the response to resolve that alias to a model ID.

A successful call returns a `ModelInfo` object. The example response with status 200 contains eleven top-level fields:

- `id`, `display_name` and `line`
- `lifecycle`, `created_at`, `deprecated_at` and `retires_at`
- `max_input_tokens` and `max_tokens`
- `capabilities`, a nested object of `supported` flags
- `type`, whose value is `"model"`

That example describes Claude Opus 5.5. An excerpt shows how its naming and status fields are filled in:

```json
{
  "id": "claude-opus-5-5",
  "display_name": "Claude Opus 5.5",
  "lifecycle": "active",
  "line": "opus",
  "type": "model"
}
```

The excerpt names the same model in three ways. The model ID, `claude-opus-5-5`, is in `id`. The readable name, Claude Opus 5.5, is in `display_name`. The model's line, `opus`, is in `line`. The `lifecycle` field holds the value `"active"` for this example.